Inbound leads go cold quickly, and slow replies are the cheapest problem on the list to repair. Those two reasons are why the time to a first response is given outsized attention. A median beyond 24 hours is red by default, between 1 and 24 hours is yellow, and below 1 hour is green. The reasoning and the cutoffs both belong to the response speed entry in the thresholds file for growth-pulse, a skill in Anthropic's small-business plugin.